An engineering lead at a property management firm reviews a draft design that pulls in five different Zoom developer products for a single modest feature. He wants a rule for cutting it down. The `choose-zoom-approach` skill in the partner-built Zoom plugin, found in Anthropic's knowledge-work-plugins repository, gives Claude one guiding principle: "Pick the smallest correct Zoom surface for the job, then layer in only the supporting pieces that are actually required." A surface here means one of Zoom's integration products, such as the REST API, Webhooks or the Meeting SDK.

The principle works in two steps. First comes the smallest surface that correctly solves the problem. Additional components come second, and only when the job requires them. For the lead's draft, that means identifying the one primary surface and removing every extra piece the feature can do without.